**Q: Bottom line: what did Claude change for Chronograph's business?**

Anthropic's case study says Chronograph's AI-first operating model became a competitive advantage in client pitches, with faster turnaround times and more responsive service. The private equity portfolio monitoring company, which uses Claude Enterprise, handles more complex client needs and product development without traditional headcount scaling, and the case study says this improves unit economics as it grows.

Charlie Tafoya, Co-Founder and CEO, put it this way: "Claude has changed what's possible for a company our size. I am especially pleased to see how Claude's capabilities have helped our junior employees ramp up and deliver impact beyond their traditional role boundaries."